Five years of continuous use makes §15 Incontestability available for a US trademark. Between the 5th and 6th anniversary of registration, the owner files a §8 Declaration of Use (§71 where the mark is a Madrid designation), and at year 10 and each 10 years after, a combined §8/§9 renewal. A late §8 or §9 filing has 6 months of grace at a surcharge, although no grace covers the use itself. These are the US trademark rules as stated by the ip-legal portfolio skill in Anthropic's claude-for-legal repository, which directs users to verify deadlines before acting.